Mechanics at a chain of auto-repair shops chat with a diagnostic helper all day, and the transcript for one stubborn transmission can get very long. The developer reaches Claude through the Messages API on Amazon Bedrock, which is listed separately from Amazon Bedrock (bedrock-runtime). She wants morning notes reduced to a summary and the latest readings preserved exactly. Keep-tail compaction does that: older messages are summarized and recent turns follow the summary word for word.

On Amazon Bedrock it is in beta, requires `compact-2026-09-04`, and covers eleven models: Claude Fable 5.1, Mythos 5.1, Fable 5, Mythos 5, Opus 5.5, Opus 5, Opus 4.8, Opus 4.7, Sonnet 5.5, Sonnet 5 and Haiku 5.5. Claude Fable 5.2, Mythos 5.2, Opus 5.6, Sonnet 5.6, Opus 4.6 and Sonnet 4.6 appear for bedrock-runtime but are missing from this list.